Token usage with no inference region set can be isolated in the legacy Claude Enterprise report `GET /v1/organizations/analytics/usage_report` by passing `not_available` to `inference_geos[]`, a filter that also takes `global` and `us`. Fast or standard inference mode is chosen with `fast` or `standard` in `speeds[]`. The two context-window pricing tiers, `0-200k` and `200k-1M`, are the values of `context_windows[]`. To see separate rows per region, mode or tier, add `inference_geo`, `speed` or `context_window` to `group_by[]`.

```http
GET /v1/organizations/analytics/usage_report?starting_at=2026-03-01T00:00:00Z&inference_geos[]=not_available&group_by[]=context_window
```